There are two ways to give a sub-agent its tools in the Python library of Anthropic's Agent SDK workshop (anthropics/agent-sdk-workshop). You can name the tools one by one, each in the form `mcp__category__tool`. You can also supply entire tool categories at once through the workshop's helper:

```python
_tools_for(...)
```

Either way, the tools available to the sub-agent are set by the `tools` field of its `AgentDefinition`.